Harvey's workflow automation lets users set up agents that handle multi-step tasks, and its Claude Marketplace listing names due diligence reports, disclosure reviews, and regulatory filings as examples. The listing divides the work between people and software this way: "Your team handles the judgment calls; Harvey handles the rest." Harvey is a legal AI platform powered by Claude.